A crossword app's release-notes agent runs its tools on the studio's own build box. When the developer attaches the app's GitHub repository to a new deployment, the call returns a 400:

```
Environment env_... is a self-hosted environment. `resources` are not supported with self-hosted environments.
```

The rule behind it applies to sessions and deployments alike in Claude Managed Agents (beta). A `self_hosted` environment, one whose tool execution happens on the developer's infrastructure, accepts `memory_store` as its only resource type, and `file` or `github_repository` resources are refused. The developer should drop the repository resource, pass a pointer via `sessions.create(metadata={...})`, and have the studio's orchestrator clone it before dispatch. Even memory stores are unavailable to self-hosted sessions on Claude Platform on AWS and Claude Models on Google Cloud (Anthropic managed).